**`Files.Read.All` sounds huge. If we approve it for the Claude Desktop Microsoft 365 connector, can Claude read every file in our tenant?**

It can't. In Claude for Government, the connector uses delegated permissions, which let the application act on a member's behalf only within what that member can already do. Each person signs in individually, so `Files.Read.All` means Claude can read the files that the signed-in member is able to open, and nothing beyond them.

The same limit covers all Microsoft 365 content: if the member can't open it, Claude can't reach it. Your current Microsoft 365 permissions, sharing rules, and Conditional Access policies continue to apply exactly as they do today.